**The four eras of AI coding in Michael Truell's account**

Michael Truell, co-founder of the AI coding platform Cursor, told Anthropic in a customer Q&A that programming was long hard for a specific reason: computers could not fill in the gaps, so a programmer had to spell everything out exactly. He said that building software is now starting to feel like working with a human colleague.

Truell divided the change into four eras: the tab era, the assistive editor era, the coding agents era and, most recently, remote agents.

The first era shares its name with Tab, one of Cursor's earliest features. Tab predicts the next set of things a programmer is going to do across a codebase. Truell cited it as a feature for which access to fast versions of Anthropic models was important.

His description of working in Cursor at the time of the interview centered on delegation. It looks, he said, like asking a bunch of helpers to go and build parts of your software. People with no engineering background can build their own internal tools, purpose-built for their workflow.

For the remote agents era, Truell named an important blocker to tackle: giving coding agents their own computer. Cursor had been doing recent product work on remote coding agents that can run for long periods of time. Such an agent can come back and show its work with a video of what it ran and tested. Truell credited the computer use capabilities coming out of new Claude model releases with enabling this work, without naming a particular model version.